**Guarding a permission prompt against accidental approval (TypeScript Agent SDK)**

Some permission requests must not be granted by one accidental keypress. For these, an app's approval prompt starts on decline, leaves approve unselected and drops any single-key approve shortcut. The TypeScript Agent SDK (v0.3.268 or later) marks such requests by setting `defaultToNo` to `true` in the options of the `canUseTool` callback. The variables below belong to the app's own prompt:

```typescript
const startOnDecline = options.defaultToNo === true;
const offerOneKeyApprove = !options.defaultToNo;
```